Lena administers Claude for a company split into several child organizations. A manager shared a project with a group that includes people from more than one of them, and now some group members can open it while others cannot. Lena suspects the group's visibility setting.

The cause is more likely organization membership. With group sharing for Claude projects (Enterprise plans, currently in beta), group members get access only if they are also members of the organization the project belongs to. A group can span child organizations, but a shared project stays scoped to its own organization.

Group visibility does something else: it controls who can find a group in the sharing picker, not who can reach a project that is already shared. Members who belong to the project's organization can open the project even if the group isn't visible to their organization.